To cut traffic to her screening server, an engineer at an online education company plans to stop inspecting messages on claude.ai. Her reasoning is that upload screening now handles attached lesson scripts.

That change would leave a gap. File checks, the Inference hooks beta for Claude Enterprise organizations, send upload details to an AI security server. However, the Claude app can read a plain text or code file itself and send the text along with the message. A file check never sees that text. Only a prompt check can, so **Check prompts and tool calls** should stay on alongside **Check files**.

Both kinds of check use the same endpoint and signing secret, so her one server handles them. Prompt checks have a limit here too: of a long text, a prompt check might see only part, or nothing. Her rules shouldn't assume a lengthy script arrives complete.